**Q: I came across a Morningstar listing while browsing Claude plugins. What is it actually for?**

The Morningstar plugin, listed in the Claude plugin marketplace on claude.com, enables financial analysis using Morningstar's proprietary data and research. It reaches that data and research through the Morningstar MCP server (MCP stands for Model Context Protocol). The work it supports centers on funds and ETFs (exchange-traded funds). Its included skills cover screening funds, summarizing a single fund, comparing two funds, analyzing a fund's Morningstar Medalist Rating, and finding the official names of Morningstar datapoints. The marketplace page for the plugin has an "Add to Claude" link.